**Permission Modes Compared: Terminal and Tab Lookups in the Claude VS Code Extension**

The Claude extension for VS Code can look up the commands a user recently ran in the integrated terminal, with their output, and can check which files are open in tabs. Each such check is called a lookup. Whether Claude asks for approval before a lookup depends on the permission mode the extension is in.

| Mode | Does Claude ask before a lookup? |
|---|---|
| Auto (the default) | It might not ask |
| Plan | It might not ask |
| Bypass permissions | It might not ask |
| Manual | It asks first |
| Accept edits | It asks first |

Because Auto is the default mode, a user who has never changed modes may find that Claude reads recent terminal commands or open tabs without a prompt. Manual and Accept edits are the two modes in which an approval request comes first.

Permission rules offer control that does not depend on the mode. A rule can make Claude request approval before every lookup in any mode, including Auto, Plan and Bypass permissions. Rules can also switch off Claude's access to recent terminal commands, to open tabs, or to both.

Some setups do not have these lookups at all. Anthropic lists third-party providers and configurations with telemetry turned off among the setups where the feature is not available.